**Retrospective: three gaps in a first week on Enterprise Frontier Safeguards**

This illustrative retrospective follows a team that moved its internal code-review assistant into a new Claude Platform workspace with Enterprise Frontier Safeguards (EFS, in beta).

**Gap 1: real traffic started right after saving.** The team assumed that picking its bucket under **Sealed Safety Data storage** redirected data instantly. That setting names where Anthropic sends Sealed Safety Data, the encrypted prompts, responses, and model reasoning. Until the selection takes effect, that data might go to Anthropic-managed storage. A new workspace isn't exempt, and neither is an organization with a Legacy Zero Data Retention (ZDR) arrangement. The exception is an existing workspace on **Legacy ZDR** getting its first bucket, which didn't describe this workspace.

*Corrective action:* send only test requests with no sensitive data, watch for the first new object under `slab/` or `safeguards-data/slab/` in the bucket, then wait 10 more minutes.

**Gap 2: nobody checked the Compliance API.** It happened to be on, but the plan never verified it. Any request sent while it is off has no Transcript, which leaves the team unable to review that request later.

*Corrective action:* confirm that the Compliance API is on before the first request, and keep it on.

**Gap 3: Safety Cases had no route to the team.** **Safety Case and Transcript storage** was still at **Not copied to your storage**. With that value, Safety Cases reach a team only when the organization has access to the Safety Cases API, and this organization didn't have it.

*Corrective action:* the admin selected the bucket for that setting, which is allowed after setup as well as during it.